`invalid_redirect_uri` is an error covered in the troubleshooting notes of the Asana plugin for Claude Code. To clear it, the redirect URL in the user's Asana app must be exactly the following, and `--callback-port` must be `8080`:

```
http://localhost:8080/callback
```

A different port is allowed, provided the user registers `http://localhost:<PORT>/callback` in the Asana app so that it matches.